`` `<flag>` before `remote-control` is not carried over to the sessions Remote Control starts `` is a Claude Code command-line message about flag position. The `<flag>` placeholder is filled with the flag you typed. It means that this flag, written ahead of the word `remote-control` in the command, does not reach the sessions that Remote Control starts.